**Q: I'm new to building MCP servers. My client only needs to read some data from the server, like a list of files. What's the MCP way to do that?**

Define a resource. In the Model Context Protocol (MCP), resources are how a server exposes data to its clients. If you have written a web backend, the closest comparison is a GET request handler in a typical HTTP server: the client asks for something, and the server hands back the data.

Resources suit any case where the client needs to fetch information from your server. Two typical features built on them are file browsing, which matches your list of files, and document mentions, where a user refers to a file by typing `@document_name` in a prompt.